The competitive-brief skill in Anthropic's product-management plugin opens with a scoping step in which Claude asks the user three questions. The first is which specific competitor or competitors to analyze, or which feature area to compare across competitors. The second is the focus: full product comparison, specific feature area, pricing/packaging, go-to-market, or positioning. The third is context, meaning the decision the brief will inform, such as product strategy, sales enablement, investor/board materials, or feature prioritization.